Claude for PowerPoint (also named Claude in PowerPoint) does more than generate new slides: it edits slide content as well. Editing is one of its basic abilities, next to creating a deck from a prompt and keeping a presentation on-brand. A user who wants the content of a slide changed can have Claude do it without leaving the PowerPoint app.